**One of my Claude Code subagents loads, but a setting in it seems dead. I suspect a typo. How do I confirm?**

Use the debug log, because Claude Code ignores unrecognized frontmatter fields without reporting an error. Start it from your shell with debugging on:

```bash
claude --debug
```

Then open the log at `~/.claude/debug/<session-id>.txt` and search for the phrase `does not recognize or apply`.

This check finds misspelled top-level fields in a subagent that did load, and it requires Claude Code v2.1.296 or later. When you fix the name, remember that multi-word fields are camelCase, as in `maxTurns` and `disallowedTools`. A subagent file that didn't load at all is a separate problem.